Typing a URL by hand, a developer at a restaurant-ordering company wants tokens for either of two Claude models, but only those used through one API key of its Claude Console organization.

One request to the Usage and Cost Analytics API covers it. In a query string, a filter is written in bracket notation and repeated once per value. Values inside the same filter are joined with OR, while separate filters are joined with AND:

```text
GET /v1/organizations/analytics/usage?starting_at=2026-09-01T00:00:00Z&ending_at=2026-09-08T00:00:00Z&models[]=claude-opus-5-6&models[]=claude-sonnet-5&api_key_ids[]=apikey_01Rj2N8SVvo6BePZj99NhmiT
```

This reads as (`claude-opus-5-6` OR `claude-sonnet-5`) AND that key. A single filter accepts up to 100 values, so a list of 150 key IDs won't fit in one. The API is in beta and expects `anthropic-beta: analytics-usage-cost-2026-08-24` plus `anthropic-version` on each request.